**Telling the code grader what kind of output to expect**

A code grader checks JSON, Python, and regular expressions with different validators, so a Claude prompt evaluation needs every task in its test dataset to state which type of output is expected. The prompt that generates the dataset should be revised to supply that information as `"json"`, `"python"`, or `"regex"`. The value is stored beside `task` in a field named `format`.

```json
{
    "task": "Description of task",
    "format": "python"
}
```